**Does the Wix plugin for Claude just write code, or can it actually talk to Wix?**

It can connect to Wix directly. The Wix plugin for Claude has a built-in MCP server, the component that links the plugin to Wix's platform. Its marketplace listing names three kinds of work that this connection supports: direct site management, eCommerce operations and CMS (content management system) operations. The server comes as part of the plugin, alongside the 16 skills that cover the Wix CLI development workflow.